**Am I right that changing the tunnel on an `anthropic_beta_tunnel_certificate` forces Terraform to rebuild it?**

Yes. The `tunnel_id` argument of `anthropic_beta_tunnel_certificate` in the Anthropic Terraform provider is a required String holding the ID of the tunnel, which has the form `tnl_...`. It cannot be updated in place. Giving it a different value replaces the resource: Terraform destroys the existing certificate resource and re-creates it. In a typical configuration the value comes from a tunnel resource, as in `tunnel_id = anthropic_beta_tunnel.example_beta_tunnel.id`.